Hannah manages office systems for a publishing house and has never touched the company's data warehouse. She needs to message the Snowflake administrator before setting up Claude for the editorial channels, and she'd like to request everything in one message instead of three.

The Claude Tag Snowflake connect form has just two fields, so she needs two values:

- **Claude's programmatic access token** takes the programmatic access token generated in Snowflake for the dedicated user created for Claude.
- **Allowed websites** takes the Snowflake account's host, for example `yourorg-youraccount.snowflakecomputing.com`.

Hannah asks for a token rather than a key pair, which the connector doesn't support, and for the exact host, since a wildcard under `snowflakecomputing.com` can't be saved. She reaches the form from **Organization settings > Claude Tag > Claude's connectors** by clicking **Add** and selecting **Snowflake**.